At a theater ticketing company, two teams bring different requests to the same meeting. The seating-map team needs its agent's commands to run on company machines, where the map-rendering tools are installed. The platform team must hold agent definitions, sessions, and session history in storage that it operates itself.

These needs map to different options in Claude Managed Agents. The seating-map team only needs tools to run on its infrastructure, so self-hosted sandboxes are enough: the team hosts the isolated workspaces, and Anthropic runs the service.

The platform team's requirement calls for self-hosted Claude Managed Agents. Storage for agents, sessions, and session history is part of the service, so storing them yourself means hosting the service too. That choice brings extra work, namely running and securing a server, its database, and the sandboxes, and some features exist only on Anthropic's hosted service.